Claude Code's Bash sandbox, when it is on, prevents a sandboxed call to the Anthropic CLI (`ant`) from saving a renewed OAuth token, and the user may then have to sign in again. The workaround depends on the `expires` time shown by `ant auth status`. After that time has passed, the user first types this in Claude Code:

```
! ant models list
```

The leading `!` runs the command outside the sandbox.